A recipe generator has a shared request builder that always fills in its randomness settings, with `temperature` at the default 1.0. The developer assumed that a default value was harmless, yet every call returns a 400 error after the switch to Claude API version `2026-10-21`.

That version removes the sampling parameters `temperature`, `top_p` and `top_k`. Sending any one of them in a Messages request or a Message Batch request is an error whatever the value, the default included. All three have to be deleted from the request body, as in this one:

```json
{
  "model": "claude-opus-5-6",
  "max_tokens": 1024,
  "messages": [{"role": "user", "content": "Hello, Claude"}]
}
```

The latest major versions of the Anthropic SDKs and the `ant` CLI have dropped the three parameters as well, so they are gone from the SDK types and the CLI flags.